A trivia-night host bot has always used Haiku models, and its maintainer wants to stay in that family while adding one improvement: early rounds boiled down to a summary, with the reasoning from recent rounds still usable. Pubs license the bot on several clouds.

Compaction and preserved thinking fits. In this Messages API beta, enabled with the `compact-2026-09-04` header, the API summarizes older messages and thinking blocks in kept turns can remain valid. Claude Haiku 5.5 is the sole Haiku model listed. Like Claude Opus 5.5 and Claude Sonnet 5.5, it is supported everywhere the beta is offered: the Claude API, Claude Models on Google Cloud (Google managed), both Microsoft Foundry hosting options, Amazon Bedrock and Claude Platform on AWS. One caution applies to Claude Haiku 5.5: `block_binding`, the setting that controls how failed thinking blocks are handled, works only with `thinking: {"type": "adaptive"}`.